**Can my gateway count on every Claude Tag token saying which Slack channel the request came from?**

No, the Slack claims in a Claude Tag identity token are conditional. `slack_workspace_id` is present when the request came from a Slack workspace your organization owns, except in cases such as a channel shared with another workspace in your Enterprise Grid. `platform`, with the value `slack`, is present whenever `slack_workspace_id` is. `slack_channel_id` appears only when `slack_workspace_id` is present and Claude is acting in one channel rather than a whole workspace.

A missing claim is omitted from the token, never sent empty. If a rule of yours needs `slack_workspace_id` or `slack_channel_id`, have it refuse any token that lacks the claim.